A K–12 school qualifies, but a higher education institution does not. A qualifying healthcare organization gets in, while a healthcare system is left out. Government agencies and political campaigns are also ineligible, whereas 501(c)(3) organizations and equivalent bodies in other countries are accepted. These lines mark who may receive Claude for nonprofits, the nonprofit-priced Claude Team and Enterprise plans from Anthropic.